The job-post-builder skill in Anthropic's Small Business plugin has two ways to move an offer letter toward DocuSign: a browser flow driven by Claude in Chrome, and a fallback email drafted through a connected mail connector. If neither path works, the skill treats the offer letter `.docx` on disk as a complete outcome. Claude is told to say that the routing did not happen and to hand the file over to the user.